The pass criteria for a test of sign-up from a connector (signing in with Claude, a beta service on Claude Platform) are a sequence of screens. Signing in with the test Claude account brings up Claude's approval page. Approving leads to your sign-up steps, if you have any, and then your permission screen. Allowing access returns you to Claude with the connector connected. Confirm as well that your privacy policy and terms appeared before the account was created, then remove the custom connector.